A shift supervisor at a bakery chain writes daily updates with Claude Desktop and copies them into Teams herself. Some go to an ongoing conversation with her manager, some to the stores' channel, and now and then she opens a fresh conversation with a new driver.

Those three habits map to the three Teams write scopes (Microsoft Graph permissions) of the local Microsoft 365 connector:

| Scope | What it enables |
| - | - |
| `ChatMessage.Send` | Posting messages in existing Teams chats |
| `ChannelMessage.Send` | Posting and replying to messages in Teams channels |
| `Chat.Create` | Starting 1:1 and group Teams chats |

A write tool appears only when its scope is in the connector entry's list, so an administrator can grant just the ones she needs. Each chosen scope goes in the `scope` field, alongside the standard scopes to keep, and must be consented on the app registration.